On his wide desktop monitor, Ken used to see a list of changed files appear by itself whenever Claude Code began editing. He dismissed it once last Tuesday, and it hasn't returned in any session since.

That list is the diff panel, available in fullscreen rendering in a git repository on Claude Code v2.1.287 or later. It opens on its own once Claude starts editing files if the terminal is at least 144 columns wide. Closing it is remembered: the panel stays closed in that session and later ones until `/diff` is run again.

Ken runs `/diff` to bring it back. Opening it himself has a second effect. Later sessions open the panel as soon as Claude edits a file in any terminal wide enough to fit it, which means 110 columns, so the 144-column threshold no longer limits him.